**Our service account has the developer role in our Claude organization. Its key can list organization webhook endpoints just fine, so it should be able to rotate a signing secret too, right?**

No, replacing a signing secret needs the `admin` role. For organization webhooks (beta on the Claude API, header `webhooks-2026-10-07`), permissions follow the account's organization role when you use a personal key, a service account key, or an `org:admin` token that isn't scoped to a non-default workspace.

| Request | Role needed |
| --- | --- |
| List or get endpoints | `developer` or `admin` |
| Create, update, or delete endpoints | `admin` |
| Replace a signing secret | `admin` |

A `developer` account is therefore limited to reading endpoints. Use an account with the `admin` role for changes, or use an Admin API key, which can make every endpoint management request.